**Claude apps gateway won't start after enabling developer identity forwarding**

A Claude apps gateway will not boot if an upstream is told to forward developer identity while it still targets the Anthropic API. Leaving `base_url` out of a `provider: anthropic` entry in `gateway.yaml` triggers this, because the Anthropic API is the default destination. Choose the URL with care: developers' email addresses go to any server written in that field, so it should be a proxy that you run yourself. The setting these rules govern is `forward_user_identity`, available from Claude Code v2.1.233 on the gateway.